**Two risks for an assistant wired to outside servers**

A bookstore chain's staff assistant looks up stock and supplier orders through outside tool servers, attached to Claude API requests with the MCP connector. Ahead of a move from Claude Sonnet 5.5 to Claude Sonnet 5.6, the developer asks what could go wrong with those connections. There are two things to check.

The first is naming. Claude Sonnet 5.6 returns a 400 error for some MCP server names that Claude Sonnet 5.5 accepts, and a rejected server has to be renamed.

The second is a changing tool list. When a request sends a thinking block back, the API checks that the system prompt, tools, and messages before it haven't changed. If the supplier's MCP server adds a tool mid-conversation, the check can fail, and Claude Sonnet 5.6 returns the "bound to a different conversation" 400 error by default.